**Q: I assumed that attaching a Claude Tag bundle to a channel overrides the workspace's bundles. So why can Claude still use the workspace's repos and plugins in that channel?**

Bundles add up; they don't override. A bundle is a group of access items that applies at one of three scopes: **Slack** (every connected workspace and channel), a workspace, or a channel. A channel sees the union of every bundle applying at the channel itself, its workspace, and **Slack**, so a narrower scope adds to the wider ones. Repository grants and plugins are combined the same way, and the channel gets every repository and plugin from any bundle in its chain. The **Claude's access** table on the channel's page shows the full result, inherited items included.